**Q: I'm new to this. After I delete a skill with the Claude API, do I get an empty response, or is there something I can read to confirm it worked?**

You get a JSON body. The Delete Skill endpoint (beta, `DELETE /v1/skills/{skill_id}`) returns a `BetaDeletedSkill` object. A successful response has status 200 and looks like this example:

```json
{
  "id": "skill_01JAbcdefghijklmnopqrstuvw",
  "skill_id": "skill_01JAbcdefghijklmnopqrstuvw",
  "type": "skill_deleted"
}
```

The `type` field reads `skill_deleted`, which is the value to look for as confirmation. In the example, the skill's ID appears twice, once under `id` and once under `skill_id`, so both fields identify the skill that was removed.